**Can you block a pending action by taking the tool away?**

Not dependably on a self-hosted worker, which can still run a call after the server has closed it. Here is what happens in a Claude Managed Agents session with async tools: the waiting call receives a server-written error result, a later answer from you is ignored, and the calling script goes on running. That sequence is triggered by removing the tool from the primary thread's agent. It differs from a `user.interrupt`, which ends the scripts on the threads it reaches.